**Claude Opus 4.8 handles mid-conversation system messages for us. Claude Sonnet 5 has a higher version number, so it's safe to swap in?**

No. Claude Sonnet 5 is excluded, whatever its number suggests. It supports none of three related features: system messages placed mid-conversation, mid-conversation tool changes (beta), and turn-scoped system messages that use `clear_at` (beta).

All three share a single model list:

- Opus: Claude Opus 4.8, Opus 5, Opus 5.5 and Opus 5.6
- Sonnet: Claude Sonnet 5.5 and Sonnet 5.6
- Haiku: Claude Haiku 5.5
- Fable: Claude Fable 5, Fable 5.1 and Fable 5.2
- Mythos: Claude Mythos 5, Mythos 5.1 and Mythos 5.2

For a Sonnet model, choose 5.5 or 5.6. Amazon Bedrock narrows support further depending on which of its APIs you call.